Aiko, a product owner at a language school, types "write a spec for this" and is unsure what else to say.

Claude Academy's AI-native SDLC playbook spells it out. She opens a Claude session with the organization's skills (its written policies) available and attaches intent.md, the approved request. Her prompt points at the intent, names the constraints and demands flagged concerns. The playbook's example reads:

```text
Read the attached intent.md and produce a requirements and design spec for integrating it into our existing codebase. Apply the skills available to you so the plan conforms to our brand guidelines, security policies and UX standards. Document the spec fully as spec.md, ready to hand to the engineering team. Describe clearly any areas of concern, especially where you cannot satisfy contradicting policies.
```

The output is spec.md, which Aiko then reviews.